`allowedEgressHosts`, a Claude Desktop managed configuration key whose older name is `coworkEgressAllowedHosts`, began accepting object entries in v20.3155.1 (2026-12-24). An object has a `host` and at least one limit. The limit is `surfaces`, with `claude` or `code`, or `tools`, with `WebFetch`. A list made only of objects leaves the rest counting as unset. Adding the entry `"none.invalid"` keeps the rest blocked, as an empty list does. Older versions skip object entries.